**First running result and new running output (Claude API)**

A first running result, the initial `running` result of an async tool call, is not a place for output. If Claude's response was left out of `messages`, the last `user` message still holds this block, and the new result is also running, leave the block as it is. There are two ways to deliver the output. Keep waiting and include it in the call's final result, or send the request again and deliver it as a late result (a later `tool_result` for the call) after Claude's response.